**Q: Am I right that the `supplier-quote-request` skill uses our plant's own standard commercial terms in the package it builds for suppliers?**

Yes. In Step 5 of its workflow, this skill in Anthropic's Claude for Manufacturing plugin attaches commercial terms taken from the plant's configured standard. The terms cover five areas: payment, freight, packaging, liability and tooling ownership.

The skill's inputs list shows where that standard lives. Standard quality clauses and terms come from `## Plant context`, which is captured during the plugin's `onboarding` skill, and they take the form of configuration and a Microsoft 365 template. The terms are attached after the quality clause list (Step 4) and before the response schedule and format (Step 6).